# Worked example: replacing a worker's environment key with `cma-server-admin`

A team runs self-hosted Claude Managed Agents on Kubernetes and has its own workers polling the server for environment `env_01595EKxaaTTGwwY3kyXdtbs`. The workers use an environment key that the team created, and it is due for replacement.

The operator works in a shell where `ANTHROPIC_API_KEY` holds the server API key, and keeps a port-forward to the server running in another terminal so that `http://127.0.0.1:8400` answers. Each command pipes the server API key in and passes `-key-file -`. An operator who reaches the server at a different address passes that address as `-base-url` and needs no port-forward.

First comes a new key for the same environment:

```bash
echo "$ANTHROPIC_API_KEY" | ./cma-server-admin mint-key \
  -base-url http://127.0.0.1:8400 -env env_01595EKxaaTTGwwY3kyXdtbs -key-file -
```

`mint-key` prints the key, and it writes the key's ID and expiry to standard error. The operator sets the new value as `ANTHROPIC_ENVIRONMENT_KEY` for every process that polls and restarts each of them.

Revoking needs the old key's ID, which `list-keys` shows when given the same three flags:

```bash
echo "$ANTHROPIC_API_KEY" | ./cma-server-admin list-keys \
  -base-url http://127.0.0.1:8400 -env env_01595EKxaaTTGwwY3kyXdtbs -key-file -
```

The old key turns out to be `etok_01AbCdEfGhIjKlMnOpQrStUv`. Before going on, the operator confirms that no worker still uses it, since a worker holding a revoked key receives a `401` error and gives up the session it was serving. Then the key is revoked:

```bash
echo "$ANTHROPIC_API_KEY" | ./cma-server-admin revoke-key \
  -base-url http://127.0.0.1:8400 -env env_01595EKxaaTTGwwY3kyXdtbs \
  -key-id etok_01AbCdEfGhIjKlMnOpQrStUv -key-file -
```